Root cause, how the problem was spotted, fix, lesson: these four labeled parts make up a short invented incident report about slow inventory responses in a fictional online shop's stack. The report concerns 99th-percentile (p99) latency on the inventory service and carries the date 2026-03-03. It is INC-2190, one of the sample past-incident write-ups kept under `ship-your-first-managed-agent/memory-seed/incidents` in the anthropics/cwc-workshops repository on GitHub. That folder belongs to Anthropic's "Ship Your First Managed Agent" workshop, a sample built on Claude Managed Agents that is not maintained and does not accept contributions.